Ngozi's Claude Code mod, a plugin with JavaScript hooks, adds a tool-call count to the line that animates while Claude works. At the start of a session it reads `Thinking · tool calls: 0…`, which tells her nothing. Until something happens, she wants the ordinary look.

That line is the `Spinner` render site, a place a `ui.render` hook can redraw. Returning `next(e)` from the hook leaves a site as Claude Code draws it, and a hook often does this for some events and not others. One condition fixes her mod:

```javascript
let calls = 0

on('tool.call', async ($, e, next) => {
  calls += 1
  $.ui.invalidate('ui.render')
  return next(e)
})

on('ui.render', { component: 'Spinner' }, async ($, e, next) => {
  if (calls === 0) return next(e)
  return next({ ...e, props: { ...e.props, suffix: ' · tool calls: ' + calls + '…' } })
})
```

Before the first tool call, the spinner shows `Thinking…`, as it does without the mod.